**Non-streaming output of the refusal fallback middleware**

The client-side refusal fallback middleware (beta, Claude SDKs) returns one message for a non-streaming call that it retried. That message opens with a `fallback` block per handover from one model to the next; PHP adds the block only for retries that carried a credit token. The message's `usage` belongs to the last request. When the fallback list runs out, the result is the last refusal, unchanged.